Marcus is a customer success manager whose calendar mixes team standups, one-on-ones with his boss, and renewal calls with clients. He worries that an automated prep briefing would spend pages on the standups.

The weekly-brief command in the Common Room plugin, a partner-built plugin in Anthropic's knowledge-work-plugins repository, is written to leave those out. Its first step tells Claude to use the calendar connector, which the command writes as `~~calendar`, to retrieve all external customer-facing meetings in the date range. That range is the next 7 days unless Marcus specifies another. The step then adds:

```
Filter out internal meetings — focus on calls with customers, prospects, or partners.
```

Under that instruction, Marcus's standups and one-on-ones are dropped, while his client renewal calls, along with any prospect or partner calls, go on to be researched.